Dmitri designs an interactive fiction app that calls Claude through Google Cloud's Vertex AI. He has an idea for steering the plot: open Claude's reasoning from the previous turn, rewrite a few sentences, and send it back so the model seems to have reached his preferred conclusion. He wonders why that text carries a long token next to it.

The token is the cryptographic signature attached to every thinking block, the part of an extended thinking response that holds Claude's reasoning process. It exists to prevent exactly this kind of tampering. Claude relies heavily on the thinking content when it generates responses, so keeping that content unmodified is crucial for safe and consistent behavior. Should Dmitri edit the thinking text and include it in a later turn, signature validation will fail. His app has to leave the thinking blocks unaltered.